Getting keyboard focus out of a doc's text in Claude Docs can't be done with Tab, which only indents list items, steps through table cells, or switches between title and body. The exit normally leads to the toolbar's first button, which shows the current doc tab's name or just "Tabs". In a view-only or comment-only doc with the doc tab list shown beside the text, focus enters that list instead. An open pop-up or formatting toolbar absorbs the first press, and further presses reach the artifact panel. The key for all of this is Escape.